**Up to four suggestions, or a question, before the user types**

As many as four suggested pieces of work, or a question about what Claude needs to know, can appear in a Cowork project's chat unprompted. Claude produces these after reading the files, when the project has a goal, a linked folder, or files from the computer. A project with nothing but a name after a few seconds gets a question about where to begin. This opening message comes in the user's first project if the user hasn't written yet, in organizations that use their own model provider for Claude Desktop and have the project coordinator on.